A separate workspace is the tool for applying Enterprise Frontier Safeguards (EFS) selectively on Claude Platform. EFS, a beta Zero Data Retention offering for eligible organizations, covers every request to every model in a workspace where it has taken effect, so traffic that should be on EFS and traffic that shouldn't need different workspaces. Adding one is not disruptive to what already exists: the organization's current workspaces stay as they are, and so do the Developer API keys that belong to them.